The StackQL MCP Server, a Claude marketplace plugin for querying and provisioning cloud infrastructure with SQL over the Model Context Protocol (MCP), ships as a multiplatform bundle. Its listing says the bundle contains binaries for three platforms: darwin, linux and windows. The choice among those binaries falls to the host, which selects one via `platform_overrides`.